"Let's use the test key for now and swap it later," suggests a developer on a comic-book lettering tool, about to connect an encryption key to the team's Claude workspace through Terraform.

There is no swapping later. A key attached to a workspace can't be detached or replaced. Editing the key resource isn't a way around that either: in the Anthropic Terraform provider, the `provider_config` of an `anthropic_external_key` can't be changed once any workspace uses that key. A team that wants a different key has to create a new workspace with it.

So the team picks the intended key before attaching anything, and grants Anthropic access to it first, which is required ahead of the attachment. The attachment steps then depend on the platform that the Terraform provider block uses.